Confirming that Claude grasps a prompt-supplied knowledge base does not require writing the trial questions by hand. The prompt can hand that job to Claude. In Anthropic's IT support example, the reply made up a user who could not log into email and answered from the Active Directory password entry, then made up a remote worker and answered from the VPN entry, using the requested response format both times. The technique is simply asking Claude to write test questions for itself and answer them using the knowledge base.